Most files and artifacts in a Claude Enterprise organization are reached through IDs found on chat messages or project attachments, but one kind of document can be enumerated directly in the Compliance API. It shows an empty `versions` list, a `null` `published_version_id`, and the `artifact_type` value `claude_docs`. These are Claude Docs documents, and the endpoint that returns them is List code artifacts. A beta download, `GET /v1/compliance/apps/code/artifacts/{artifact_id}/content?multi_file_format=zip`, supplies the text a document holds now.